**Where the two extra repository secrets come from**

A repository that runs the Claude Code GitHub Action through a cloud provider always holds that provider's secrets, and it holds two more when the action's identity is a custom GitHub App. One value is the App ID, found on the app's settings page and stored as `APP_ID`. The other is the content of the `.pem` file downloaded when you generate the app's private key, stored as `APP_PRIVATE_KEY`. The app itself must also be installed on that same repository.